# Review comments on a draft provider summary for Claude Desktop on 3P

A colleague drafted a short summary of inference providers for Claude Desktop in third-party (3P) mode, where the app sends model requests through a provider the customer configures. Four lines needed changes.

> Draft: "Claude Models on Google Cloud (Anthropic managed): Google bills us and Google's terms cover the chats."

The first half is right, since Google Cloud bills the usage. The second half is wrong. With this provider, conversations are sent to Anthropic, and Anthropic's Commercial Terms of Service govern them. Suggested text: "Billed by Google Cloud; conversations go to Anthropic under the Commercial Terms."

> Draft: "The Anthropic API isn't an option in third-party mode."

It is an option. The Anthropic API, also called the Claude API, can be configured directly as the provider. In that case our Anthropic agreement covers inference billing and data terms, and Anthropic processes conversation data under the same agreement.

> Draft: "Microsoft Foundry always runs Claude on Azure."

Foundry has two hosting options for Claude models: Hosted on Azure and Hosted on Anthropic. The customer chooses between them while configuring the model deployment in Microsoft Foundry. A deployment that is Hosted on Anthropic sends prompts and completions to Anthropic's own infrastructure for inference, so "always" has to go. Please state which option the deployment uses, because the line depends on it.

> Draft: "Anthropic certifications: link to be added."

Use the Anthropic Trust Center, trust.anthropic.com. Anthropic's certifications and compliance reports are available there.